**Do the usual write wildcards freeze key registrations?**

*Our guardrail denies `Create*`, `Update*`, and `Delete*` in `aws-external-anthropic`. I take it nobody can touch encryption key registrations on Claude Platform on AWS?*

Two write actions slip past that guardrail. `RegisterKey`, which registers a customer-managed AWS KMS key, and `DisableKey`, which removes a registration, match none of those three wildcards. `DisableKey` escapes `Delete*` even though its route uses the HTTP `DELETE` method, since the wildcard is compared with the action name. Only `UpdateKey` is caught by your current patterns.

Blocking all write routes under `/v1/organizations/external_keys` takes a deny on three actions:

```text
aws-external-anthropic:RegisterKey
aws-external-anthropic:UpdateKey
aws-external-anthropic:DisableKey
```